**How to use the plugin changes in Claude Code 2.1.94 to 2.1.98**

These steps are for authors of Claude Code plugins, which can supply skills, hooks and output styles.

1. **Set the skill's name in its frontmatter.** A plugin may declare skills with this entry:

   ```json
   "skills": ["./"]
   ```

   Since version 2.1.94, a skill declared this way is invoked by the `name` in its frontmatter. Earlier, the directory basename was used. The frontmatter value gives the skill a stable name across install methods.

2. **Reload without restarting.** From version 2.1.98, running `/reload-plugins` picks up skills that a plugin provides, with no restart of Claude Code.

3. **Use the new output style field.** Version 2.1.94 added support for the `keep-coding-instructions` frontmatter field in plugin output styles.

4. **Title sessions from a hook.** Also in 2.1.94, `UserPromptSubmit` hooks gained `hookSpecificOutput.sessionTitle`, which sets the title of the session.

5. **Read hook failures in the transcript.** When a hook produces an error in version 2.1.98, the transcript entry includes the first line of stderr. That line lets a user diagnose the problem without running with `--debug`.

6. **Consult `/claude-api` for API work.** According to the changelog for 2.1.97 and 2.1.98, the `/claude-api` skill was extended to cover Managed Agents as well as the Claude API.

Steps 1, 3 and 4 rely on behavior introduced in 2.1.94, while steps 2 and 5 rely on improvements that shipped in 2.1.98.